`processing_status` and `result.result.type` report state at different levels in Claude's Message Batches API, which processes Messages API requests asynchronously. `processing_status` belongs to the batch object and covers the batch as a whole: `"ended"` once it is complete, `"canceling"` after a cancel call. `result.result.type` belongs to an individual result and tells what happened to that single request, with the values `"succeeded"`, `"errored"`, `"canceled"` and `"expired"`.